A skeptical senior partner says he will not sign off on policy wording that a chatbot made up. Before he reads any AI-assisted draft, he wants to know where each clause came from.

The policy-starter skill, in the ai-governance-legal plugin of Anthropic's claude-for-legal repository, makes this its first discipline: "Source from published model policies, not from invention." It tells Claude to search for and read the ABA AI Toolkit, state bar guidance, ILTA's model policy, CLOC's templates, and peer-firm or peer-company policies that are public. Claude is then to cite what each source says and adapt it. The skill's instruction is "don't generate policy language out of thin air."

The output also includes a sources block. It remains a draft for attorney review and adoption, so the partner checks the cited material and makes the decisions himself.